**Before I stamp a cache marker onto the newest message in Claude's Ruby runner, what should I check?**

Check three things: the entry's `:role` is `:user`, its `:content` is an Array, and each block's `:type` is `:tool_result`. Those are symbols, while the cache type is the string `"ephemeral"`. With the Ruby SDK's beta tool runner, created by `client.beta.messages.tool_runner(...)`, the loop looks like this:

```ruby
loop do
  message = runner.next_message
  break unless message

  last = runner.params[:messages].last
  if last && last[:role] == :user && last[:content].is_a?(Array)
    last[:content].each do |block|
      block[:cache_control] = {type: "ephemeral"} if block[:type] == :tool_result
    end
  end

  break if message.stop_reason != :tool_use
end
```

`cache_control` enables prompt caching on each tool result. The loop has two exits: `next_message` returning nil, and a `stop_reason` other than `:tool_use`.